Offline Files is the Windows feature that keeps a network folder available offline, as with a redirected Documents folder. For tasks in Claude Desktop on third-party (3P), users should not attach a folder of this kind. A shell command that the agent runs there to rename or save a file can delete the file instead, from both the user's computer and the file server. The deletion can happen even if the user never approved deleting files.